**Annotated example: building Claude Tag API headers in Python without the SDK**

A small service calls the Claude Tag API (the beta API with which Claude Enterprise organizations manage Claude Tag in Slack) over plain HTTP. It must supply the same headers that a cURL request carries, so it builds them in one function.

```python
import os

def claude_tag_headers(has_json_body: bool) -> dict:
    headers = {
        "x-api-key": os.environ["ANTHROPIC_API_KEY"],               # 1
        "anthropic-version": "2026-10-21",                          # 2
        "anthropic-beta": "experimental-claude-tag-2026-10-21",     # 3
    }
    if has_json_body:
        headers["content-type"] = "application/json"                # 4
    return headers                                                  # 5
```

1. The variable name follows Anthropic's samples. Its value must be an Enterprise Admin API key, created by the primary owner at **Organization settings > API** in claude.ai and belonging to the whole Claude Enterprise organization. If the variable holds a key from the Claude Console, it won't work here.
2. The version header goes on every request.
3. So does the beta header. Leave it out and each call comes back `404`, exactly as a nonexistent endpoint would.
4. Only a request with a JSON body needs the content type, which is why it is conditional.
5. Two things are deliberately absent. There is no organization value, because the key decides which organization is acted on and no request names one. There is no `anthropic-workspace-id` either: the API ignores it, as nothing in Claude Tag belongs to a Claude Platform workspace.

Lines 2 and 3 are unnecessary with an SDK or with `ant beta:organization:claude-tag` in the `ant` CLI, since both add those two headers themselves.